As a requirement, `max-tokens-3-5-sonnet-2024-07-15` ended on August 19, 2024. This Claude API beta header value had been the way to request outputs of up to 8,192 tokens from Claude Sonnet 3.5 since July 15, 2024. Once the longer output length graduated from beta, a request for it no longer needed this line:

```
anthropic-beta: max-tokens-3-5-sonnet-2024-07-15
```

The change concerned Claude Sonnet 3.5 and its 8,192-token outputs specifically.